**Structured intake for Zoom Meeting SDK problems**

The Zoom plugin is a partner-built Claude plugin in the anthropics/knowledge-work-plugins GitHub repository, made for planning, building and debugging Zoom integrations. Among its Meeting SDK references is "Meeting SDK Triage Intake (What to Ask First)", which calls itself the fastest way to turn a vague "Meeting SDK isn't working" question into an answer.

The intake collects information in six steps:

1. Which SDK and which platform
2. On the web, Client View or Component View
3. Join or start, and the role
4. The exact inputs
5. The symptom bucket
6. A minimal reproduction plus logs

Step one pins down the environment. The platform is one of `web`, `android`, `ios`, `react-native`, `electron`, `windows`, `macos` or `linux`. Alongside it the developer names the exact SDK package and version, and adds the Zoom client version if it is relevant.

Step five asks for a single category for the problem. There are four to choose from: signature/auth, web environment, UI/customization and media.

The sixth and final step gathers evidence. Every report should include the minimal steps that reproduce the problem and the SDK logs, for which the intake points to `general/references/sdk-logs-troubleshooting.md`. Web reports carry extra items: the browser and operating system, any console errors, and whether a corporate proxy or an adblocker is present.